The `customer-inquiry-intake` skill in Anthropic's Claude for Manufacturing plugin reads RFQs, which are customer requests for a price and delivery date, into a consistent intake form. When a drawing arrives as an image with no dimensions in text, the skill tells Claude to extract what is visible and mark the line for human review. Its rule is "Never infer a tolerance from a drawing." A feature with no callout that sits under a general tolerance note is a separate case: Claude is told to apply the note, record `reading_basis: general_note` and cite the note, because that counts as reading.